`top_k` is one of three sampling parameters, along with `temperature` and `top_p`, that can't appear in a Messages API request body for Claude Sonnet 5.6. Presence alone produces a 400 error, and a default value is no exception. Delete all three and steer the model through the prompt. The change matters for code moving from Claude Sonnet 4.6, Claude Sonnet 4.5, Claude Sonnet 4 or Claude Haiku 4.5. API versions earlier than `2026-10-21` are more lenient: they reject only a non-default value, or a request that sends both `temperature` and `top_p`.